Raw video in the Zoom Meeting SDK for Linux comes in five resolutions, `ZoomSDKResolution_90P`, `_180P`, `_360P`, `_720P` and `_1080P`, one of which is chosen like this:

```cpp
videoHelper->setRawDataResolution(ZoomSDKResolution_720P);
```

An app subscribes to a user's video with `subscribe(uint32_t userId, ZoomSDKRawDataType)` and stops with `unSubscribe()`; both, like the resolution setter, return `SDKError`. `getResolution()` reports a `ZoomSDKResolution`, and `getSubscribeId()` gives the user ID as a `uint32_t`. The partner-built Zoom plugin's Linux reference assigns these methods to `IZoomSDKRenderer`.